**We log prompt-cache reads and total input sent per agent run. Can either number stand in for task budget consumption?**

Neither one can. Task budgets (Claude API beta, header `task-budgets-2026-03-13`, available on models such as `claude-opus-5-6`) count each message once, however many times you transmit it. Anthropic's three-request audit example shows the gap. The client sent roughly 20, then 7,800, then 13,000 input tokens, about 20,820 altogether. The user message went over the wire three times and the first assistant message twice. Yet the budget fell by just 19,000 of its 100,000 tokens. The cumulative payload was larger than that, and the prompt-cached input on requests 2 and 3 was larger still. Both of your metrics grow with repeated history, which the budget skips.